`visitor_management:read` belongs to the Visitor Management group of Zoom's classic OAuth scopes and is described as "View visitor management information". The Zoom plugin's classic scopes reference in anthropics/knowledge-work-plugins associates two APIs with it. One is Get a list of visitors by location, and the other is Invitation details by invitationID.